An engineer integrating Anthropic Sandbox Runtime (srt) into a build system calls several of its functions directly. She needs to know which accept the user's filesystem rules as written, and which expect plain names.

`getDefaultWritePaths()` and `expandWindowsFsPaths()` take the lists as configured, so she passes the configured lists to them as they are.

`wrapCommandWithSandboxLinux()` behaves differently. It takes every path it is handed for a name, as bubblewrap, the Linux sandboxing tool srt uses, does. It skips a string in `allowOnly` that has `*`, `?`, `[` or `]` and is not the name of a path by srt's existence rule. Under that rule, an allow entry names a path only when the part holding those characters exists as itself, with no symbolic link from the first such component on.